On a machine where the Workload Identity Federation environment variables are all set, the Anthropic SDK uses them before the active profile, which it finds through `<config_dir>/active_config` or else under the name `default`. To make a configuration profile (a named settings file) win over those variables, name it explicitly so that the SDK loads `<config_dir>/configs/<name>.json` first. That request is strict: if the named profile does not exist, the SDK reports an error and tries no further source. The variable that carries the name is `ANTHROPIC_PROFILE`.

```bash
export ANTHROPIC_PROFILE="production"
```